An intern at HubSpot shipped updates to production much quicker than the team's lead had done when he joined the company four years before. The lead who drew that comparison was Francesco Signoretti of HubSpot's Developer Experience AI team. Looking ahead, he anticipates that evolving AI will make his job more and more creative and free time for system design and understanding ideal user workflows. He credits Claude Code with having helped him become a better engineer.